Someone who wants a privacy policy, a cookie policy, and terms and conditions for a website or app can have all three generated by asking Claude, then add a cookie banner that collects cookie consent from visitors. Both steps, the documents first and the banner next, belong to the iubenda plugin, which appears in the Claude marketplace under the title "iubenda: Privacy policy & cookie banner".